eSentire's Atlas platform, which uses Claude for threat investigations, is expanding to ingest and respond across any security technology a customer runs, regardless of vendor stack, according to Anthropic's case study on the company. Each new integration deepens the investigative context and the response capabilities available to every investigation. CPTO Dustin Hillard said: "We're building a platform where every security signal, regardless of vendor, gets the same depth of analysis and quality of outcome."